A biostatistician reviewing a results table notices that each cell holds the best of several repeated runs, and she asks how many runs actually agreed. In Binder Gauntlet's screen, each structure predictor runs five seeds and the best seed is kept. The PD-L1 back-test in `binder-gauntlet/backtests.md`, in Anthropic's life-sciences repository, showed that this hides how marginal some hits are. Natural PD-1's Protenix value rested on one seed of five: one gave interface confidence (ipSAE) of 0.85 and four gave 0.01. Avelumab's rested on one or two seeds, depending on the orientation of its single-chain construct. BMS-936559's heavy–linker–light construct rested on none, with a best of 0.46. By contrast, the de novo binder DBL2_02 and the engineered high-affinity PD-1 were placed on all five seeds by all three programs, ESMFold2 fast, ESMFold2 full and Protenix.